**Fixing weak or batch-driven scATAC-seq results with PeakVI**

If batch dominates the results of a PeakVI analysis, strong technical effects are the stated cause, and the thing to check is that `batch_key` has been set, as in `scvi.model.PEAKVI.setup_anndata(adata, batch_key="batch")`. If clustering is poor, the stated cause is too few informative peaks, and the advice is to use variable peaks, meaning peaks selected for high variance. Both pairings of cause and solution are drawn from the troubleshooting table of the PeakVI reference in the scvi-tools skill of Anthropic's bio-research plugin.